**Q: I want Claude Code to present a client certificate to our OpenTelemetry collector. Is there one set of cert variables for metrics and another for logs?**

What determines the variables is the transport protocol, not the kind of data. Claude Code's OTLP (OpenTelemetry Protocol) exporter handles mutual TLS the same way for metrics, logs, and traces. For each signal, look at which protocol it uses: the value of `OTEL_EXPORTER_OTLP_PROTOCOL`, or a per-signal override such as `OTEL_EXPORTER_OTLP_METRICS_PROTOCOL` if you set one. A signal sent over `http/protobuf` or `http/json` uses `CLAUDE_CODE_CLIENT_CERT` and `CLAUDE_CODE_CLIENT_KEY`. A signal sent over `grpc` uses `OTEL_EXPORTER_OTLP_CLIENT_CERTIFICATE` and `OTEL_EXPORTER_OTLP_CLIENT_KEY`. Sessions exporting to the Enterprise Admin Console's collector are an exception: they always use the HTTP variables.